During code review, a teammate spots a Claude key pasted into the source of a pet adoption app that ships next week. It worked fine on their laptops, but is it safe in users' hands?

It isn't: anyone can extract a key from a shipped app and make requests billed to the account. In Claude for Foundation Models, the beta Swift package for Apple's Foundation Models framework on the OS 27 betas, `ClaudeLanguageModel` receives its credential through `auth:`, which has three options:

- `.apiKey` for iterating during development only.
- `.appAttest` for shipping without a back end.
- `.proxied` for routing requests through your own back end.

This team already runs a server, so the proxy fits. The relay at `baseURL` adds the Claude API credential server-side:

```swift
ClaudeLanguageModel(
  name: .sonnet5,
  auth: .proxied(headers: ["X-App-Token": "..."]),
  baseURL: URL(string: "https://api.example.com/claude")!
)
```